Nothing has printed for an hour in a sports-statistics backfill script, yet the process is alive. It follows workflow runs (many-piece jobs the agent starts under dynamic workflows) in a Claude Managed Agents (beta) session, using this TypeScript exit, where `openRuns` holds unfinished run IDs and `loop` labels the outer loop:

```typescript
case "session.status_idle":
  if (openRuns.size === 0 && event.stop_reason.type === "end_turn") break loop;
  break;
```

Every other idle keeps this loop waiting, so `budget_reached` and `retries_exhausted` need your own handling. A run that ends while the session is paused at its budget gets the agent's turn only after you raise or remove the budget. `retries_exhausted` means the agent gave up on an error, and it doesn't count as done. If the session goes `running` again by itself, wait for the next idle; otherwise send a `user.message` or read each result from `workflow_run.status_ended`.